**Sorting exercise with solution: Claude 5, 5.1, 5.2 and 5.5 models and their system cards**

*Task.* A system card is Anthropic's detailed documentation of one or more Claude models. Sort these eleven models into "has a card alone" and "shares a card", then count the documents: Claude Opus 5, Opus 5.5, Sonnet 5, Sonnet 5.5, Haiku 5.5, Fable 5, Fable 5.1, Fable 5.2, Mythos 5, Mythos 5.1 and Mythos 5.2.

*Solution, first pile.* Five models have a card alone.

- Claude Opus 5: https://www.anthropic.com/claude-opus-5-system-card
- Claude Opus 5.5: https://www.anthropic.com/claude-opus-5-5-system-card
- Claude Sonnet 5: https://www.anthropic.com/claude-sonnet-5-system-card
- Claude Sonnet 5.5: https://www.anthropic.com/document/claude-sonnet-5-5-system-card
- Claude Haiku 5.5: https://www.anthropic.com/document/claude-haiku-5-5-system-card

Opus 5 and Sonnet 5 have the same version number but are not paired, and the three 5.5 models likewise sit in three different documents.

*Solution, second pile.* Six models share a card, and each pair consists of a Claude Fable model and the Claude Mythos model with the matching version.

- Fable 5 and Mythos 5: https://www.anthropic.com/claude-fable-5-mythos-5-system-card
- Fable 5.1 and Mythos 5.1: https://www.anthropic.com/claude-fable-5-1-mythos-5-1-system-card
- Fable 5.2 and Mythos 5.2: https://www.anthropic.com/document/claude-fable-5-2-mythos-5-2-system-card

*Count.* Five single-model cards plus three shared cards make eight documents for eleven models.

*Two wrong answers to check for.* A total of eleven comes from giving Fable and Mythos separate cards. A total below eight comes from merging documents that are separate, such as treating Claude Opus 5.5 as part of the Claude Opus 5 System Card or Claude Sonnet 5.5 as part of the Claude Sonnet 5 System Card.